**Filing the access request now. Least-privilege role for a self-hosted worker on Google Cloud?**

Ask for `roles/claude.user` on the project. That's the role a Claude Managed Agents self-hosted worker needs on Claude Models on Google Cloud (Anthropic managed), where the worker is one you've written yourself and authenticates with Google Cloud credentials.

State the reach accurately in the request: the role covers every workspace in the project, including ones your worker never serves. `roles/claude.admin` would also let the worker function, but it adds organization-level access on top, so it's the broader of the two grants. If other teams have workspaces in the same project and need separate access, each of those teams should get its own project.